At a nonprofit housing charity, the chief operating officer holds the most powerful Claude account and uses it for every small admin request. Tired of the interruptions, she proposes giving three staff the highest access she can.

Claude Enterprise handles this through roles, which gate every action in organization settings. The built-in ones are Primary Owner, Owner, Admin and User, and an organization can define custom roles. The Primary Owner holds actions that no other role can perform, so it should be kept out of day-to-day admin duty.

She should list what each of the three staff members actually has to do and give each the least-powerful role that covers that job. Because built-in role capabilities shift as the product evolves, the Roles and permissions help article is the place to check the current capability matrix before assigning anything.